Grant writers at a small conservation nonprofit use an in-house tool that drafts proposal paragraphs through an official OpenAI SDK. The volunteer who maintains it wants to see how Claude handles the same drafts, and she has one free weekend, which is too short to rebuild the tool.

Anthropic's OpenAI SDK compatibility layer suits this job. It is a stable feature of the Claude API that lets code written for an official OpenAI SDK call Claude after a few changes: the base URL, the API key and the model name. She can run last year's proposals through a model such as `claude-opus-5-6` and compare the results.

The layer exists mainly for testing and comparing model capabilities. For most use cases, Anthropic does not consider it a production-ready or long-term solution, so her weekend experiment should be treated as an evaluation.